**I teach middle school and know almost nothing about how AI works. Is there a short lesson from Anthropic aimed at teachers?**

Yes. Claude Academy's AI Fluency for K-12 Educators course includes a lesson called "AI capabilities and limitations," built around a 12-minute video. By the end of it, you should be able to define generative AI and explain how it differs from other types of AI, recognize its key characteristics and technological foundations, and identify its major current capabilities and limitations. The video covers what generative AI is, how it works at a high level, and why it sometimes sounds confident when it is wrong. The lesson also includes a hands-on exercise with Claude and a short reflection.